Sherman Act § 2 monopolization appears in the claim-chart skill's element templates, part of Anthropic's claude-for-legal repository, with four baseline elements. The first is possession of monopoly power in the relevant market. The second is willful acquisition or maintenance of that power, as distinct from growth or development that results from a superior product, business acumen or historic accident. Antitrust injury and damages complete the list. These elements are a baseline rather than controlling law and should be confirmed before mapping.